Anthropic's customer case study on Binti, a child welfare technology company, describes the administrative burden that social workers face. It says they often spend half or more of their time on administrative tasks instead of directly with children and families, and that there is a nationwide shortage of social workers. According to the case study, turnover is made worse by staff frustration with outdated tools such as 70-column Excel spreadsheets, paper forms, sticky notes and 20-year-old legacy government systems.